A thread create request in the Claude Messages API can start from nothing but a `compaction` block, the summary from beta threshold compaction. No `user` message is required. Send it with the thread's `tools` and the unchanged beta headers `message-threads-2026-08-12` and `compact-2026-01-12`. Keep `pause_after_compaction` at `true`.

```json
{
  "model": "claude-opus-5-6",
  "max_tokens": 16000,
  "cache_control": { "type": "ephemeral" },
  "system": "...",
  "thread": { "type": "create" },
  "context_management": {
    "edits": [{ "type": "compact_20260112", "pause_after_compaction": true }]
  },
  "messages": [
    {
      "role": "assistant",
      "content": [
        { "type": "compaction", "content": "Summary of the conversation: ..." }
      ]
    }
  ]
}
```